**Getting progress updates while the agent's scripts run**

A chat window built on Claude Managed Agents may stay empty for a while although the agent is busy. With async tools enabled, a response that launches a script, or waits on one, might carry text that never reaches the client as its own event. Asking directly helps: send a `user.message` requesting a report, which raises the chance of getting one while scripts remain open. The event that may be absent in these cases is `agent.message`.